**Split metadata: the hostname that must be listed**

Split metadata on a Claude Enterprise MCP tunnel comes with a check for each MCP server that you add. Open that server's `/.well-known/oauth-protected-resource` document and read `authorization_servers`. It has to list the hostname of the authorization server's route, or sign-in can fail. When the hostname is there, continue with the standard connector steps. When it is absent, edit the document first and add the connector afterward.